**My understanding is that Binder Gauntlet gives HLA class II results as a comparison, not as a pass/fail score. Correct?**

Correct. After scanning 15-mer peptides against a reference DRB1 panel, the Binder Gauntlet skill (anthropics/life-sciences) has Claude report predicted strong-binder density per 100 residues. That figure appears beside the same number for reference proteins, which must be run identically. The approach matches the general rule of the skill's developability reference, which is to report values, compare them to reference proteins or controls, and not invent pass/fail cut-offs. The scan happens only when a predictor such as NetMHCIIpan, IEDB consensus or MixMHC2pred is installed, and licensed where required.